An async web service for a wedding-venue marketplace saves each venue's brochure to disk, then opens it and reads the bytes by hand before sending it to Claude. The developer would like to drop that reading code.

In the Python SDK, the `file` argument of `client.files.upload()`, the upload call of the Claude Files API, accepts three forms: a `(filename, content, content_type)` tuple, an open binary file object, or a `pathlib.Path` (any `PathLike` works).

```python
client.files.upload(file=("venue.pdf", open("venue.pdf", "rb"), "application/pdf"))
client.files.upload(file=open("venue.pdf", "rb"))
client.files.upload(file=Path("venue.pdf"))
```

The path form suits this service. The SDK reads the file itself, and passing a path is async-safe with `AsyncAnthropic`, the asynchronous client. The tuple form is the one that spells out the filename and content type. `client.files` needs SDK 0.124.0 or later and no beta header.